After her backend fetches a forecast, a developer building a rooftop restaurant's reservation helper wonders whether she can send Claude just the answer. In the Claude Messages API, the follow-up request repeats the same `tools` array and carries the conversation so far. The `messages` come in order: the original user question, the assistant turn with its `text` block and its `tool_use` block (Claude's call), and finally a user turn with the `tool_result` block (the output).

```json
{
  "model": "claude-opus-5-6",
  "max_tokens": 16000,
  "tools": [{
    "name": "get_weather",
    "description": "Get current weather for a location",
    "input_schema": {
      "type": "object",
      "properties": {"location": {"type": "string", "description": "City name"}},
      "required": ["location"]
    }
  }],
  "messages": [
    {"role": "user", "content": "What is the weather in Paris?"},
    {"role": "assistant", "content": [
      {"type": "text", "text": "Let me check the weather."},
      {"type": "tool_use", "id": "toolu_abc123", "name": "get_weather", "input": {"location": "Paris"}}
    ]},
    {"role": "user", "content": [
      {"type": "tool_result", "tool_use_id": "toolu_abc123", "content": "72°F and sunny"}
    ]}
  ]
}
```

She POSTs this body to `https://api.anthropic.com/v1/messages`.